A regional bakery runs a dozen delivery vans, and its owner already uses Claude for planning. Her vans report into MyGeotab, and she wants to discuss what they are doing in the same place where she does the rest of her thinking.

MyGeotab MCP is meant for this. It is a plugin listed in the Claude marketplace on claude.com, and it brings a fleet's live data from MyGeotab into Claude. Its tagline reads "Bring your fleet into Claude — analyze, manage, and act." The listing is at claude.com/marketplace/plugins/mygeotab-mcp-prod and carries an "Add to Claude" link, which opens in a new tab. According to the listing, once the live data is in Claude she can also act on it without leaving the conversation.